**Our teardown script archives a Claude Managed Agents memory store that's already archived, then deletes it. How many webhooks will that produce?**

One event: `memory_store.deleted`. In Managed Agents (beta), archiving a store that's already archived emits nothing, while deleting an archived store does emit the deletion event.

The delete cascades to the memories and memory versions in the store, and none of those produce their own events. The lone `memory_store.deleted` is your signal that all of it is gone.

Handle it differently from most webhooks, where you'd fetch the resource by `data.id`. After deletion no object remains to fetch, so treat the event as final. The same event can still be delivered more than once, so deduplicate on the top-level `event.id`.